Step 8 of the competitive-analysis skill in Anthropic's anthropics/financial-services repository is named strategic context. It has Claude cover four topics in the competitive landscape deck: M&A (mergers and acquisitions) transactions with their multiples and rationale, partnership trends, capital raising patterns and regulatory developments. The layout for the M&A transaction table is kept in a separate file of the skill, `references/schemas.md`.